A morning summary that Claude used to produce in `ops-warehouse` stopped arriving the day after Kenji Zulu moved all `ops-*` channels onto the company's own runners. Claude posted no message explaining why.

The cause is how Claude Tag treats routines under a channel rule, which matches channels by name and can assign them a self-hosted environment. A routine that Claude created in Slack is unable to start a new session on a rule's environment. Its run waits, and Claude says nothing about it in the channel.

Routines of other kinds behave differently: any other routine in a matching channel uses the rule's environment, unless that routine has an environment of its own. An Owner like Kenji should look through the matching channels for routines Claude created in Slack before choosing an environment on the rule.